# Questions and answers on the plugin-settings skill

The plugin-settings skill belongs to the plugin-dev toolkit for Claude Code plugins. It covers `.local.md` settings files, which begin with YAML frontmatter: key-value lines enclosed by `---` markers.

**How does a bash hook read a single value?**
Once the frontmatter lines are in a variable named `FRONTMATTER`, the skill's pattern locates the line for the key, removes the key, and takes off any surrounding double quotes. The word `field` is a placeholder for the real key:

```bash
VALUE=$(echo "$FRONTMATTER" | grep '^field:' | sed 's/field: *//' | sed 's/^"\(.*\)"$/\1/')
```

**Are there ready-made tools?**
Two development tools are in the skill's `scripts/` directory. For extracting frontmatter fields there is `parse-frontmatter.sh`, and for checking a settings file's structure there is `validate-settings.sh`.

**Where is parsing explained in full?**
The complete guide to parsing YAML frontmatter and markdown bodies is `references/parsing-techniques.md`. The skill's other reference file, `references/real-world-examples.md`, examines the multi-agent-swarm and ralph-loop implementations in depth.

**At what point does parsing get implemented?**
It is the fourth of seven steps in the skill's workflow for adding settings to a plugin. Three steps precede it: designing the schema (fields, types and defaults), creating a template file in the plugin documentation, and adding `.claude/*.local.md` to gitignore. After parsing is implemented in hooks or commands, the author applies the quick-exit pattern, checking that the file exists and checking its `enabled` field. The last two steps are documenting the settings in the README with a template and reminding users that Claude Code must be restarted for changes to take effect.